An engineer has left a city's public works department, and his laptop is on Rafael's desk, waiting to be reissued to a new hire. Rafael already deactivated the engineer in the organization admin portal of their Claude for government organization. He expects that the engineer's chats and project work disappeared from the machine at the same moment.

They did not. Selecting **Deactivate** on the **Users** page signs the account out everywhere, refuses sign-in, and releases the seat, but the user's Claude Desktop conversations and projects stay on the devices they used.

Clearing them is a separate job. The steps are described under Removing data in the Claude Desktop documentation, and Rafael follows them for this laptop and for any other device on which the engineer used Claude Desktop.